During an on-call shift, Nadia sees sessions receiving 503 errors right after a colleague edited the filter script to call a slow lookup tool. She had assumed that a broken script would simply be skipped.

Claude Code's self-hosted Agent Proxy doesn't skip it. The request hook, the executable named `request`, has three meaningful exit codes: 0 passes, 2 blocks, and 3 responds. Anything else makes the proxy answer 503:

* another exit code
* death by a signal
* exit 3 with no output
* no exit within the timeout

At the timeout, the proxy kills the hook's process group. In none of these cases does the request fall back to Anthropic's check. Nadia tests the script against each of the four causes, starting with how long the new lookup takes.